An apprentice estimator wants to check a pocket's run time by hand and asks what arithmetic produced it, and who chose the cutter.

The feature path of the quote-build skill in Anthropic's Claude for Manufacturing plugin computes cut time per feature from the cutting data for the material and tool class, where SFM is surface speed and chip load is per tooth:

```
spindle speed = SFM × 3.82 ÷ tool diameter
feed          = speed × chip load × flutes
time          = cut length ÷ feed
```

Tool diameter, flutes, stepover and depth of cut are assumptions, and each is named on the operation. The reason is that the estimator confirmed the operation list at Gate 3, not the tooling, so the apprentice should read those values as assumed rather than approved.